Two IDs sit on the job object that a furniture maker's cut-list agent has just claimed, and the developer can't tell which one identifies the job and which one identifies the conversation it belongs to.

In a webhook-triggered self-hosted worker for Claude Managed Agents (beta), `work.id` goes to `work_id` and `work.data.id` goes to `session_id`. With the Python SDK's `AsyncAnthropic` client, each `work` item yielded by `client.beta.environments.work.poller()` is run like this:

```python
await client.beta.environments.work.worker(workdir="/workspace").handle_item(
    work_id=work.id,
    environment_id=environment_id,
    session_id=work.data.id,
    environment_key=environment_key,
    work_secret=work.secret,
)
```

`handle_item()` downloads skills, runs tool calls, posts results back, and returns. The final argument carries the per-session secret, which lets the worker mount the session's memory stores. The `/workspace` directory must already exist on the handler host and be writable by the handler's user.